**I told the dream to "fix the count in section Z" and nothing changed. Why?**

The `instructions` field isn't meant for line edits. In Claude Managed Agents, a dream (research preview) runs a synthesis pass over its inputs, a memory store and past session transcripts, to produce a new output store. It is not an editor applied to the store's text, so commands aimed at specific lines, such as "change sentence X to Y" or your count fix, generally produce no change.

Save `instructions` for high-level guidance like focus areas or output conventions. To correct an individual memory, use the Memory Stores API and edit the dream's output store directly.